**"Fix with Claude Code" and "Resolve Merge Conflicts" in VS Code**

"Fix with Claude Code" is an action that the VS Code extension gained in Claude Code 2.1.331. It appears as a quick fix for errors and warnings, and on failed tests in the test peek and the Test Results view. Choosing it puts the problem into the chat box. "Resolve Merge Conflicts", added in the same release, is found in the editor title of a file that has merge conflicts and in the Merge Changes group in Source Control.